**Q: I only got back one page of our organization's webhook endpoints from the Claude API and I'm fairly sure there are more. How do I fetch the rest?**

The beta endpoint `GET /v1/organizations/webhooks` pages with cursors, meaning IDs that mark your place in the list. Look at `has_more` in the response: it tells you whether more endpoints follow this page in list order. If it's `true`, take the response's `last_id` and pass it as the `after_id` query parameter. You'll get the page of results immediately after that object.

```bash
curl "https://api.anthropic.com/v1/organizations/webhooks?after_id=$LAST_ID" \
    -H 'anthropic-beta: webhooks-2026-10-07' \
    -H "Authorization: Bearer $ANTHROPIC_API_KEY"
```

Here `$LAST_ID` holds the previous response's `last_id`. Repeat until `has_more` is `false`.